`.claude/skills`, placed at a repository's root, holds skills that Claude Managed Agents (beta) loads when the repository is mounted as a `github_repository` session resource. Discovery runs a single time for each session. It reads the repository state that was checked out at session start, so the skills found are the ones present in that starting checkout.